An access review that covers all of a Claude Enterprise organization's plugins has to branch on ownership before it asks who can use each one. If a member owns the plugin, the answer is in its shares, the record of who the owner shared it with. If the organization owns it, there are no shares to read, and access is described by installation settings. A request for an organization-owned plugin's shares gets `404`. In the Plugins API, the member-owned branch of the review calls `GET /v1/organizations/plugins/{plugin_id}/shares`.